**Nimble is only a search tool for AI agents, right? It doesn't crawl sites or anything like that?**

That's mistaken, because search is one of four capabilities. According to its listing in the Claude marketplace, Nimble "connects AI agents to the live web with vertically-tuned search, extraction, mapping, and crawling." The connector's tool names follow the same split: nimble_search for search, nimble_extract for extraction, nimble_map for mapping and nimble_crawl_run for crawling. The listing also describes tuning per domain through what it calls focus modes, which are shopping, social, news, geo and general. So crawling is part of what Nimble says it offers, alongside the other three.